Sofia runs a design studio on a Claude Team plan and invites a freelance photographer, by email, as Editor on a portfolio artifact. He writes back: his PDF won't upload, and a panel that relies on Claude does nothing for him.

These are the limits for people invited from outside your organization, a beta feature. With "Editor" access he can make changes and invite others, but he can't delete the artifact, and he can upload only images and videos. Parts of the artifact that use Claude or Sofia's connectors don't work for him.

Docs are the exception on the Claude side. People invited to a doc can ask their own Claude to work on it. If the photographer invites anyone, Sofia, as the artifact's owner, is notified.